Choosing between FIFO, LIFO, AVG or another cost basis strategy in TRES Finance, triggering a recalculation, and reviewing results per asset are all handled by one skill in the TRES Finance plugin for Claude Code. Working via the TRES MCP, that skill also deals with financial issues, missing fiat fixes, reevaluations/impairments, spec-ID rules and cost basis report exports. Its name is `tres-cost-basis`.